tiktok-account-audit is a skill in TikTok Ads Skills by PaidSync.ai, a plugin listed in the Claude marketplace. According to the listing, it audits a TikTok Ads Manager account end to end and looks at tracking first. The audit also covers whether each ad group can leave learning on its optimisation event, the attribution settings, the structure of campaigns and ad groups, and how the budget is split.